Coming from a Node project, Ravi is adding a feature that calls GitHub's API. He has three small questions: whether his imports need file extensions, how to handle a call that fails, and where the tool servers end up when the action runs.

The code conventions of the claude-code-action repository, which holds Claude Code Action, answer all three. The project sets `moduleResolution: "bundler"`, so imports don't need `.js` extensions and Ravi can leave them off. GitHub API calls should use retry logic, which lives in `src/utils/retry.ts`, so his new call goes through that.

The tool servers are MCP servers, and they are auto-installed at runtime to this path:

```
~/.claude/mcp/github-{type}-server/
```

Here `{type}` stands for the kind of server. That directory is where Ravi would look for an installed server during a run.